**Q: What problem in qualitative research was Quillit trying to solve?**

A: Anthropic's case study on Quillit, the Civicom product that uses Claude, points to two problems. The first is time. For qualitative market researchers, conducting in-depth interviews and focus groups, then transcribing, analyzing and reporting the data, is described as "immensely time-consuming." The second is lost findings: critical insights risk getting buried in transcripts and notes. Quillit applies Claude to parts of this work, such as summarizing interview transcripts and letting researchers ask specific questions about their data.